Yesterday Hannah spent an hour chatting with a locally running assistant to test how it handled cooking questions for her recipe site. This morning she started the server again, and every conversation was gone. She suspects she broke something and has begun pasting chats into a text file as a backup.

Nothing is broken. She is running the Simple Chat App from anthropics/claude-agent-sdk-demos, a demo built on the Claude Agent SDK. It keeps chats in `ChatStore`, an in-memory store, so all chats are lost on server restart.

For production use, the fix is persistent storage: Hannah should replace the in-memory `ChatStore` with a database. If she also wants Agent Sessions to survive restarts, there is a separate job to do. The SDK's conversation transcripts must be persisted, restored and kept in sync with her storage.